**Q: I have uploaded screenshots and a few PDFs. Do I need to check model compatibility before referencing them by ID?**

For the screenshots, no. For the PDFs, check. With the Claude Files API, a `file_id` can be referenced in a Messages request on any model that supports that file's type, so the deciding factor is the kind of file. Images are supported on all current Claude models. Model support for PDFs is specified with the PDF feature, so confirm there that your chosen model handles them. The same goes for other file types, such as datasets, that are used with the code execution tool: that tool's model support determines where they work.